Porting bearer-token authentication for Claude on Amazon Bedrock from one Anthropic SDK to another means renaming the setting, because each language spells it differently. The documented examples pair the token, which replaces AWS credentials, with a region such as `us-west-2`. In Go the token travels in an `aws.Config`, through `BearerAuthTokenProvider`. C# wraps it in `AnthropicBedrockApiTokenCredentials` as `BearerToken`. The TypeScript and Python clients, both called `AnthropicBedrock`, accept it as `apiKey` and `api_key` respectively.